# Subagents in Claude Code 2.1.198

A subagent is an agent that Claude Code launches to handle a delegated piece of work. Version 2.1.198, released July 1, 2026, changed how subagents ran, what they inherited, whose instructions they followed and how users defined them.

**Scheduling.** The release made background execution the default for subagents. Claude kept working on the main task while a subagent ran and was notified when it finished. Before 2.1.198 this behavior had been in a gradual rollout.

**Inheritance.** The built-in Explore agent had been running on haiku. From 2.1.198 it took the main session's model instead, capped at opus. Subagents also began inheriting the session's extended thinking configuration, and so did context compaction. The reported benefit was better output quality on delegated tasks.

**Authority.** Subagents began treating messages from the agent that launched them as normal task direction. One limit was left untouched: a message from an agent was still never treated as the user's approval. A launching agent could therefore tell a subagent what to work on, but its message could not stand in for the user's consent.

**Management.** The `/agents` wizard was removed. Two routes replaced it: asking Claude to create or manage subagents, or editing the `.claude/agents/` directory directly.

To find out whether an installation includes these changes, print its version and compare it with 2.1.198:

```bash
claude --version
```